Both APIs but only two of the three headers: that combination describes one platform for Claude's MCP connector, the beta feature for calling tools on remote Model Context Protocol (MCP) servers. The Messages API and Managed Agents each support it there with all models. For Messages API calls, the listed beta headers are `mcp-client-2025-11-20` and `mcp-client-2026-11-21`, while `mcp-client-2026-09-15` is missing from the list. The platform in question is Claude Platform on AWS.